A plant that wants to know which machines are hurting it most needs a view of every asset, not a diagnosis of one breakdown. Ranking assets both by total minutes of downtime and by how often they fail gives that view, which differs from asking "what is wrong with this machine right now." In Anthropic's Claude for Manufacturing plugin (repository anthropics/claude-plugins-official), this output is called the bad actor ranking. It comes from batch mode, Step 9 of the breakdown-diagnosis skill, which directs Claude to read `reference/bad-actor-mode.md`.